A hospital board member is asked to approve a tool that reads patient charts, and she wants to know why one health technology company picked the model it did. Qualified Health, a healthcare-native AI platform that finds patients who qualify for life-saving treatments, built its product with Claude Sonnet 4.5 and explained its choice in Anthropic's customer story.

Co-founder Justin Norden, MD, named safety as one reason. "Safety is non-negotiable in healthcare," he said. He added that "Anthropic has been a clear leader in building models with strong safety foundations, and that was an important factor in our decision-making." This is Norden's own assessment. It sits beside Qualified Health's internal benchmarking, which combines automated testing with structured review by practicing physicians, and in which Norden said Claude performed strongest for this work.